**`tool_result` blocks and user text on Claude Sonnet 5.5**

A `tool_result` block should never contain words the user typed. Of all placements, this is the one Claude Sonnet 5.5 most often mistakes for prompt injection, that is, malicious instructions hidden in tool output. Input that arrives mid-turn is delivered as a user turn instead. Take the user message that carries the `tool_result` blocks and add the user's words as a text block following the final result:

```text
user message:
  1. tool_result block
  2. tool_result block (last one)
  3. text block with the user's words
```